`/claude-api prompt-audit` was improved in Claude Code 2.1.335. After the change it flags three kinds of text: broad ask-first rules, always-delegate instructions, and "treat earlier answers as done" lines. The improved command also keeps stop-early guidance that the model needs.

```
/claude-api prompt-audit
```